**Design note: writing long Claude Tag tasks so that a restart costs little**

*Context.* Our team gives Claude Tag long tasks in Slack threads. Each thread's session runs on a sandbox machine, and that machine can stop partway through a turn, which Claude reports as a disconnect.

*What a restart looks like.* When Claude resumes on a different machine, it edits its disconnect message to read: "I've restarted on a fresh machine. Uncommitted changes from before the restart may not have carried over, so I'll re-check my work before continuing. No need to mention me." Nobody has to prompt it. We wait until Claude posts in the thread, and it re-checks its earlier work before going on.

*What is safe and what is at risk.*

| After a disconnect | Status |
|---|---|
| The thread's conversation | Intact |
| Work pushed to a branch | Intact |
| Work opened as a pull request | Intact |
| Work posted into the thread | Intact |
| Files and drafts only on the stopped machine | May not carry over to a fresh one |

*Decision.* The risk sits in the last row, so our long-running requests move work out of it:

1. For code, the request asks Claude to commit and push early.
2. For written work, it asks Claude to post drafts into the thread as it goes.
3. The task's definition of done, our statement of when it is finished, includes "push the branch" or "post the file".

With these three habits, nothing we need lives only in the thread's workspace.